**Validating a specific branch or commit of a marketplace repository**

To test a release branch of a plugin marketplace kept in a public github.com repository, a Claude Enterprise organization supplies the repository's `https://` address, which is mandatory, and names the branch. A complete commit SHA of 40 characters works in place of a branch name. With neither given, or with `null`, validation uses whichever branch synchronization would use, typically the default one. The Python SDK passes these as `repository_url` and `ref` to the Plugins API's `validate_repository`:

```python
client = anthropic.Anthropic()

report = client.organization.plugin_marketplaces.validate_repository(
    repository_url="https://github.com/example-org/claude-plugins",
    ref="release-candidate",
)
print(f"total_plugin_count: {report.total_plugin_count}")
```